A freelance developer follows an old blog post that tells him to check spending in Claude Code with one command and activity statistics with another. When he types either one, he lands in the same tabbed view, and he wonders whether his installation is misconfigured.

Nothing is wrong. Claude Code 2.1.118 (April 23, 2026) merged `/cost` and `/stats` into `/usage`. The two older commands were kept as typing shortcuts, and each one opened the relevant tab of `/usage`.

He can learn `/usage` as the single entry point, or keep typing `/cost` and `/stats` from habit to jump to the matching tab. In the VS Code extension, a later release, 2.1.120 (April 28, 2026), made `/usage` open the native Account & Usage dialog in place of plain-text session cost.